Claude Console retention settings, including every kind of zero data retention (ZDR), stop at the Console organization and do not reach Microsoft Foundry. Calls to Claude made through Foundry are outside those settings even when one customer owns both the Console organization and the Azure subscription. What Anthropic retains from Foundry calls is instead configured by Anthropic for each Azure subscription. The rule is the same for Hosted on Azure and Hosted on Anthropic deployments.